**Quickest way to run the Postgres session store tests locally?**

*Claude Agent SDK for Python repo, Docker available. Commands, please.*

The tests for the Postgres reference adapter `PostgresSessionStore` need a real server and skip unless `SESSION_STORE_POSTGRES_URL` is set. Install the optional dependency groups, start Postgres in a container, and then run pytest with the variable pointing at it:

```bash
pip install -e '.[dev,examples]'

docker run -d -p 5432:5432 -e POSTGRES_PASSWORD=postgres postgres:16-alpine

SESSION_STORE_POSTGRES_URL=postgresql://postgres:postgres@localhost:5432/postgres \
    pytest tests/test_example_postgres_session_store.py -v
```

The container uses the `postgres:16-alpine` image and publishes port 5432, and the URL uses the same password that you passed as `POSTGRES_PASSWORD`. Each run works in a random-suffixed table that is dropped on teardown.